**Code review: choosing keys for Claude API rate-limit entries**

A pull request indexes the parsed JSON from `GET /v1/organizations/rate_limits`, the Claude API endpoint that lists an organization's Messages API rate limits. The response's `data` array has one `OrganizationRateLimit` entry per rate-limit group, each with `type`, `id`, `group`, `limits` and `models`. The submitted Python was:

```python
index = {}
for entry in response["data"]:
    index[entry["group"]["display_name"]] = {
        "rate_limit_id": entry["group"]["id"],
        "models": sorted(entry["models"]),
    }
```

**Comment 1: the key is unstable.** `display_name`, for example `Claude Sonnet 4.x`, is a label on model groups that exists for display and may change. A model group's durable key is `group.id`, an opaque value like `rlg_01VPTCmyiu5ZLsWkcxYG2pY8` that never changes and is identical in every organization.

**Comment 2: the wrong identifier is saved as `rate_limit_id`.** Setting a workspace's overrides for a group takes the entry's top-level `id`, not `group.id`. That top-level value is stable inside one organization and different in another, so it should not be copied between organizations.

**Comment 3: `sorted` fails on non-model entries.** `models` is `null` unless `group.type` is `model_group`. When present, it includes aliases and reflects only the models this organization can access.

The revised version handles model families only:

```python
index = {}
for entry in response["data"]:
    group = entry["group"]
    if group["type"] != "model_group":
        continue
    index[group["id"]] = {
        "label": group["display_name"],
        "rate_limit_id": entry["id"],
        "models": sorted(entry["models"]),
    }
```

If the request set `limit`, the caller must also check the response's other top-level field, `next_page`, before treating `data` as complete.